A wedding caterer named Luis has years of contacts in HubSpot: past clients, suppliers and people his team already ruled out. He wonders how a ranked prospect list avoids being cluttered with all of them.

The lead-triage skill in Anthropic's small-business plugin filters HubSpot contacts with two fields. The first is `lifecyclestage`, where it keeps contacts whose stage is Lead or MQL. The second is `hs_lead_status`, where it excludes contacts marked Unqualified. A contact Luis's team has already marked Unqualified is therefore left out of the list.

The `hs_lead_status` field has a second job as a tie-break. When scores come out flat, the skill's ordering ladder starts with it, placing `NEW` before `IN_PROGRESS` before an empty value.